**Claude's default explanatory text around structured data (Claude API)**

Explanatory text is the commentary that Claude tends to add around generated content. The Claude Academy course "Building with the Claude API" describes it as a common problem when a request asks for structured data such as JSON, Python code, or bulleted lists. Claude wants to be helpful, so it surrounds the content with explanation. That habit is usually welcome, but it gets in the way when an application needs the raw data and nothing else.